Two engineers have argued for a week about whether to combine two instruction sets for their analytics agent. Each has a plausible theory, and neither has evidence.

Anthropic's data team makes every structural decision about its analytics skill by ablation: it holds the offline eval set fixed, varies exactly one component and compares pass rates. Decisions made this way include which sources to expose, whether a sub-agent earns its latency, and whether to merge two skills into one. Each run takes only an hour and, in the team's words, "replaces a lot of arguments." The practice extends to pull requests. Every meaningful skill edit gets a before/after run on the relevant eval slice, with the delta in the PR description. The team says this catches the surprisingly common case where a well-intentioned addition makes things worse.